**Signature is valid, token isn't expired, issuer matches. Still 401 from Anthropic's WIF token exchange. What's left?**

One remaining candidate is the federation rule's `match` block, which sets the claims a JWT must have. Workload Identity Federation (WIF) returns `401` `authentication_error` when a JWT verifies but its claims don't satisfy that block. Decode the token, stored here in `JWT`, and compare each claim against the rule:

```bash
jq -rR 'split(".")[1] | gsub("-";"+") | gsub("_";"/") | @base64d | fromjson' <<< "$JWT"
```

Two details deserve a close look. `subject_prefix` is compared with `sub` case-sensitively, so capitalization differences fail. `audience` needs an exact match in `aud`, and when `aud` is an array, one element must equal the string exactly. Every populated matcher has to pass.